# Worked example: moving Claude apps gateway from Okta to Microsoft Entra ID

A team runs Claude apps gateway, the endpoint where developers sign in before Claude Code reaches a model, using Anthropic's AWS example on ECS (a working example rather than a supported production deployment). Their `gateway.yaml` starts with Okta as the OpenID Connect (OIDC) provider:

```yaml
oidc:
  issuer: https://example.okta.com
  client_id: 0oa1example2
  client_secret: ${OIDC_CLIENT_SECRET}
  allowed_email_domains: [example.com]
  userinfo_fallback: true
  scopes: [openid, profile, email, offline_access, groups]
```

Two entries exist because of Okta's behavior. The id_token from the Okta org authorization server leaves out email and groups, so `userinfo_fallback: true` has the gateway obtain them from `/userinfo`. The `groups` scope is present because Okta sends groups only on request, and only if the app's groups claim filter permits them.

For Entra ID, the team points `issuer` at its tenant, deletes the `userinfo_fallback` key and drops the `groups` scope:

```yaml
oidc:
  issuer: https://login.microsoftonline.com/<tenant-id>/v2.0
  client_id: <your-client-id>
  client_secret: ${OIDC_CLIENT_SECRET}
  allowed_email_domains: [example.com]
  scopes: [openid, profile, email, offline_access]
```

The `listen`, `session`, `store` and `upstreams` blocks stay as they are, since nothing outside `oidc` is specific to Okta.

The `client_secret` line is a reference and not the secret itself. All credentials in the file work this way and resolve when the gateway boots: on ECS through `${VAR}` expansion, including `${GATEWAY_JWT_SECRET}` and `${GATEWAY_POSTGRES_URL}`, and on EKS through `${file:...}` expansion, such as `${file:/secrets/oidc-client-secret}` or `${file:/secrets/jwt-secret}`.